A bookkeeper's client has asked him what to gather before getting help deciding which products to promote. The retail boutique example for the content-strategy skill, part of Anthropic's Small Business plugin, shows three inputs.

The first is sales data, which in the sample comes from QuickBooks and covers 18 months. The second is the metric that the owner cares about; the sample owner chose revenue, and the example ranks products by it. The third is the owner's own description of busy and quiet seasons, given in the sample as "We peak April–May and November–December. Dead in July–August."

The 18 months and the choice of revenue belong to the sample vintage clothing boutique. Following that pattern, the bookkeeper can pull the sales history and ask his client to name a metric and describe the shop's seasons in a sentence.